# Reading a Managed Agents session's history: List Events and `processed_at`

In the Claude API, a Managed Agents session (beta) records its activity as events, and the List Events endpoint returns them:

```
GET /v1/sessions/{session_id}/events
```

The only path parameter is `session_id`, a string. Three request headers are accepted, each optional: `anthropic-version`, `anthropic-beta` and `anthropic-workspace-id`. The response carries a `data` array whose items are `BetaManagedAgentsSessionEvent` objects.

One timestamp governs both how that array is sorted and how it is filtered by time: the event's `processed_at` value.

**Sorting.** Events come back ordered by `processed_at`. The `order` query parameter sets the direction. It takes `"asc"` or `"desc"`, and a request that leaves it out gets `asc`, meaning chronological order.

**Time filters.** Four optional date-time query parameters narrow the range. Their names begin with `created_at`, yet every one of them is tested against `processed_at`.

| Parameter | Keeps events | Boundary |
|---|---|---|
| `created_at[gt]` | after the time | exclusive |
| `created_at[gte]` | at or after the time | inclusive |
| `created_at[lt]` | before the time | exclusive |
| `created_at[lte]` | at or before the time | inclusive |

What `processed_at` marks depends on the event type. A `user.message` event, which holds a user's message in the session conversation, has a unique `id` and a `content` array of text, image, document or redacted blocks. Its `processed_at` is the moment the agent finished processing the message. A time filter applied to user messages therefore selects by when processing ended. The field is optional and nullable on this event type, so code that reads it has to handle a missing or null value.